**Q: Label names are easier to read than GUIDs. Any reason not to use them for all my Claude Office add-in `access_policies` rules?**

Names are fragile. The `mip_label_name` identifier compares a sensitivity label's display name character for character, case-sensitive and with whitespace included. It compares against the name as the labeling client wrote it, in that user's locale. Renaming the label breaks the match.

A label's GUID, matched with `mip_label_guid`, is stable across renames and locales. For that reason the access-policies command in the claude-for-msft-365-install plugin recommends GUIDs and reserves names for one case: matching a parent group of labels by a prefix like `"Confidential - "`. It also says the admin should be told that a rename breaks the match.